**On Claude Platform on AWS, which IAM actions govern files, and does read-only access stop at seeing what files exist?**

Read-only access goes further than listing: such a principal can download file contents. The reason is that `GetFile` authorizes two routes, the metadata at `GET /v1/files/{id}` and the bytes at `GET /v1/files/{id}/content`.

Files have four actions under the `aws-external-anthropic` prefix:

| Action | Routes |
| --- | --- |
| `CreateFile` | `POST /v1/files` |
| `GetFile` | `GET /v1/files/{id}`, `GET /v1/files/{id}/content` |
| `ListFiles` | `GET /v1/files` |
| `DeleteFile` | `DELETE /v1/files/{id}` |

`ListFiles` maps only to the collection route, while anything that matches `GetFile`, including a `Get*` wildcard, opens the content route too.